**Which part of the request broke the rule?**

Tomasz is writing the error handler for an internal provisioning tool that calls the Claude API's Workspaces endpoints. When a request breaks the organization's Workspace Policy, he wants the tool to point at the offending input.

The `workspace_policy_violation` error (HTTP 400) supplies this in its details, an object of type `WorkspacePolicyViolationErrorDetails`:

```
error_code: "workspace_policy_violation"
field: WorkspacePolicyField
```

The `field` value names the request field that the broken rule applies to. The type `WorkspacePolicyField` has one documented value, `"external_key_id"`, but other values may be returned. Tomasz therefore avoids code that assumes `"external_key_id"` is the only possibility. His handler treats that value specifically, and for anything else it displays the `field` value alongside the error message, which says which rule was broken.